**The description field of an Agent Skill and the evaluation gates it affects**

An Agent Skill on Claude Platform has metadata, consisting of a name and a description, along with instructions and any bundled files in its directory. Enterprises are advised to gate approval on five dimensions. Sorting them by which part of the Skill is involved makes failures easier to reason about.

Two gates concern when the Skill activates. *Triggering accuracy* asks whether it activates for appropriate queries and remains inactive for unrelated ones; a Skill that fires whenever a spreadsheet is mentioned, even though the user only wants to talk about data, fails here. *Coexistence* asks whether introducing the Skill makes other Skills worse. The typical failure is a newcomer whose description is so broad that it takes triggers from existing Skills.

The description figures in both remedies. Declining trigger accuracy calls for updating the description or the instructions. Coexistence conflicts call for narrowing descriptions or consolidating the Skills that overlap.

The other three gates concern what happens when the Skill is used. *Isolation behavior* checks that it works correctly by itself, and a reference to a file missing from its directory is an example failure. *Instruction following* checks that Claude carries out the instructions accurately; skipped validation steps and wrong libraries count against it. *Output quality* checks for correct, useful results, so a generated report with formatting errors or missing data does not pass.

These gates exist because incorrect triggering, conflicts with other Skills, and poor instructions can each degrade an agent's performance. Evaluation should be required before production, with the Skill alone and with the existing set.